**HTTP 400 errors from Activate External Storage**

The Claude API's beta Activate External Storage method, which verifies pending External Storage (a bucket in the organization's own cloud account) and makes it available, has six specific error codes that come with HTTP status 400. Each is the value of `error.details.error_code` in the response body:

- `grant_required`
- `invalid_storage_arn`
- `organization_not_eligible`
- `provider_not_allowed`
- `storage_verification_failed`
- `user_profile_not_found`

The method can return the Claude API's general HTTP errors as well.